A QA analyst at a real-estate listings company is hand-writing a request that pretends to be Claude handing a floor plan to the company's MCP server. She isn't sure how to describe the file or how to say that the caller can send files.

Claude connector uploads use the experimental File Uploads and Downloads extension (`io.modelcontextprotocol/files`). In a curl test of an upload's first `tools/call` request, the `file` argument has `id`, `name`, `mimeType` and `size`. She sets `size` to the size of a file that she really has, and adds `digest` if the tool's schema requires it. `params._meta` carries the protocol version, the client info and the client capabilities, which declare both directions:

```json
"params": {
  "name": "save_to_folder",
  "arguments": {"folderId": "fld_8c1a", "file": {
    "id": "file-1", "name": "floor-plan.pdf",
    "mimeType": "application/pdf", "size": 41204133}},
  "_meta": {
    "io.modelcontextprotocol/protocolVersion": "2026-07-28",
    "io.modelcontextprotocol/clientInfo": {"name": "test", "version": "1"},
    "io.modelcontextprotocol/clientCapabilities": {"extensions": {
      "io.modelcontextprotocol/files": {"upload": {}, "download": {}}}}
  }
}
```